**Q: The cloud-provider workflow templates for Claude Code GitHub Actions all assume I built a custom GitHub App. I didn't. What do I edit?**

The example workflows for Amazon Bedrock, Google Cloud's Agent Platform, and Microsoft Foundry authenticate to GitHub with a custom app, but the edit for the other two identities is small.

With the official Claude GitHub App installed on the repository, delete the "Generate GitHub App token" step and also delete the `github_token` line from the `anthropics/claude-code-action@v1` step.

With GitHub's automatic token, delete the token-generation step but keep the line and change it to:

```yaml
github_token: ${{ secrets.GITHUB_TOKEN }}
```

The automatic token needs no app, but GitHub doesn't trigger your CI workflows on commits made with it.